Bootstrap and interview are the two turns of one `ClaudeSDKClient` session that build the threat model in the Claude Cookbook vulnerability detection agent (April 2026, Python Claude Agent SDK, model `claude-opus-4-7`). In the bootstrap turn, Claude reads the code with the built-in `Read` tool and drafts the context, assets, entry points and trust boundaries, threats, and the open questions the code can't answer. In the interview turn, the application owner answers those questions, Claude refines likelihood and impact, and it writes `THREAT_MODEL.md` next to the target.